After a long weekend, the developer of a Claude-powered apartment maintenance ticket router cannot remember which round he was on, or which tickets were set aside for final scoring. The `/claude-api hillclimb` workflow, a loop of eval runs and app changes, keeps this on disk in `_state.json` so that the loop survives interruptions:

```json
{ "current_round": 2, "reps": 2,
  "approve_each_round": false,
  "best": {"round": 1, "test_score": 0.70},
  "train_ids": ["case_01", "case_02"], "test_ids": ["case_17"] }
```

`current_round` is the round in progress and `reps` is the number of runs per case. `best` names the best round with its test score; rounds count from 0, the baseline. `train_ids` and `test_ids` list the cases in each split and are the only required fields. `approve_each_round` records whether each round's diff waits for a yes or no before it runs.